**Served data that disagrees with itself or with earlier runs**

Twenty-four hours in the pending state, awaiting a covering checkpoint, fails an Access Transparency event. So does losing its index, changing index or changing leaf bytes relative to what a previous run recorded, for events inside the run's window. Within one run or one `events FILE` input, an activity `id` may not occupy two indices or repeat at one index with differing content. An inclusion proof must match the requested `leaf_index`. Against the beta transparency log, `axt-verify` reports each violation as exit status `1`.